# Comparison: three kinds of tool in a multi-call Claude turn

One assistant turn from the Claude API can contain several `tool_use` blocks, each a request to run a tool. The application answers them with `tool_result` blocks. How much freedom it has in between depends on the kind of tool.

| Kind of call | Order of execution | What goes back in the next user message |
|---|---|---|
| Ordinary custom tool | Developer's choice | A `tool_result` with the output |
| Member calls of the computer use tool or browser use tool | Sequential, as listed, halting at the first failure | Results, plus the tool's prescribed text for skipped calls |
| Async tool | Developer's choice | A `tool_result` that can carry `status: "running"` |

**Ordinary custom tools.** No execution order is imposed. An application may launch everything at once with `Promise.all` or `asyncio.gather`, walk the blocks from first to last, or run some together and some in series.

**Computer use and browser use.** Several member tool calls from either tool in one turn form a batch action, and the freedom above does not extend to it. The calls run one at a time in the order Claude listed them, and the first failure ends the batch. The wording for the remaining calls is not improvised: each of the two tools defines the exact text to send.

**Async tools.** This optional feature serves slow custom tools. The call's block in the next user message can report `status: "running"`, and the real output follows in later messages.

All three rows share a rule: every `tool_use` block is answered by one `tool_result`, the answers travel together in the next user message, and `tool_use_id` ties each to its call.